**Q: So Claude Code picks `CLAUDE.md` over `AGENTS.md` when both are around. I'd honestly like it to use both. Am I stuck with that behavior, or is there a switch somewhere?**

There is a switch: the **Project instructions** setting, which controls which instruction files Claude Code loads. Type `/config` in a terminal session to open the settings panel and change it there. It lets you replace the default so that, for example, Claude always reads both `CLAUDE.md` and `AGENTS.md`, reads only `CLAUDE.md`, or reads only your organization's managed instructions. For your case, choose `claude-md-and-agents-md`; the default is `claude-md-or-agents-md`. Reading `AGENTS.md` directly requires Claude Code v2.1.277 or later, and in sessions where Claude can't read it, import it from a `CLAUDE.md`.